Information from your Claude chats can reach another app if you connect that app to Claude, because Claude can then send it such information. Merely approving a sign-in doesn't do that: your chats, projects, files, and memory aren't shared. Your Google password or login link isn't revealed either, as the app never sees what you use to log in to Claude. That boundary describes signing in to other apps with Claude, a beta feature that only some apps offer.